Priya, a platform engineer, tightened pod security in the namespace where her on-demand Claude Code runners start. Now `kubectl` reports each runner's Job as created, but no runner ever appears.

Her runners sit behind the self-hosted Agent Proxy (public beta), the proxy through which sessions on self-hosted runners reach allowed hosts. That setup calls for enforcing the `restricted` Pod Security Standard in the runners' namespace. Kubernetes still shows a Job as created when its pod has been refused, so the Job's existence doesn't prove that a runner started. When no runner starts, she lists the failed creation events:

```bash
kubectl -n claude-runners get events --field-selector reason=FailedCreate
```

The runner's pod template needs its non-root settings before the standard is enforced. These include `runAsNonRoot: true`, `allowPrivilegeEscalation: false` and dropping all capabilities.